Resolving data quality issues, analyzing session replays, managing Lexicon metadata and exploring an event taxonomy are all tasks that can be done on Mixpanel data from inside Claude. So can running funnel, retention and segmentation analyses. The integration that supports this range of work is the Mixpanel connector, found in the Claude marketplace on claude.com.